**Code review: a poller for active remote sessions (Compliance API, Python)**

This change builds query parameters for `GET /v1/compliance/apps/sessions/remote`, the Compliance API list of sessions that run in the cloud. Its goal is to find sessions with new activity.

```python
params = [
    ("order_by", "updated_at"),
    ("updated_at.gte", ninety_days_ago),
    ("updated_at.lt", now),
    ("project_ids[]", project_id),
    ("user_ids[]", user_id),
]
```

**`updated_at.lt`:** Remove it. This list has no upper bounds on update time; `updated_at.lt` and `updated_at.lte` are both unavailable. The two bounds that exist are `updated_at.gte` and `updated_at.gt`, and they work only together with `order_by=updated_at`.

**`ninety_days_ago`:** The bound on the first page has to fall within the last 30 days when ordering by `updated_at`. Anything earlier gets a 400 `invalid_request_error`. The initial load of older sessions belongs in a separate job that lists in the default order, `order_by=created_at`.

**`project_ids[]` and `user_ids[]`:** Neither can stay. With `order_by=updated_at`, the one extra filter permitted is `organization_ids[]`. Moving this pair to the `created_at` job would fail too, since `project_ids[]` cannot be combined with `user_ids[]` and demands exactly one `organization_ids[]` value, which the draft never sends.

**First run:** Keep a lower bound even when there is no saved checkpoint. Sending `order_by=updated_at` with neither `updated_at.gte` nor `updated_at.gt` is also a 400.

Suggested version:

```python
params = [
    ("order_by", "updated_at"),
    ("updated_at.gte", seven_days_ago),  # RFC 3339, such as 2024-03-01T00:00:00Z
    ("organization_ids[]", organization_id),
]
```